`artifact-style.md`, the shared style file of Anthropic's small-business plugin, warns skills against two shortcuts when they build HTML pages. The first is skipping dark mode; the file says that half of its checklist exists to prevent an unreadable page in the other theme. The second is assuming that the clipboard API works. The sandbox can block it, so skills should test it and ship the fallback, which in the copy block component selects the text for manual copying:

```js
if (navigator.clipboard?.writeText) {
  navigator.clipboard.writeText(text).then(done).catch(() => fallbackSelect(btn));
} else {
  fallbackSelect(btn);
}
```